Changing only the `model` string can break a working Claude API call. A request written for an older Claude model starts failing with a 400 once it points at Claude Sonnet 5.6, Claude Opus 5.5 or Claude Opus 5.6, if it still sets a fixed thinking budget. The cause is the leftover `thinking: {type: "enabled", budget_tokens: N}`. Two fixes work on these models: replace the object with `thinking: {type: "adaptive"}`, or delete the `thinking` parameter, which also results in adaptive thinking.